A portfolio manager covering a hardware maker wants to see each product line's size, share and growth in one table, with services kept separate. The revenue-by-product table in the initiating-coverage skill is laid out that way. The skill belongs to the equity-research plugin in Anthropic's financial-services repository, and the table is part of Step 2 in Task 2, Financial Modeling. Each product category lists its sub-products, then a category total, its % of total revenue, and its year-over-year (YoY) growth %. The row labels look like this:

```
Product Category A
  Sub-product A1
  Sub-product A2
  Sub-product A3
  Category A Total
  % of Total Rev
  YoY Growth %
```

Every other category repeats the block. At the bottom, Services Revenue and Other Revenue each get their own row, placed above TOTAL REVENUE and Total Revenue Growth %.